**`Error: Tool 'wait' not found` from a tool runner**

`Error: Tool 'wait' not found` is an example of the error that Anthropic's beta SDK tool runner produces for a tool it doesn't know. The wait tool is a part of async tools, the Messages API feature that lets Claude continue during a slow tool's run. Since the runner lacks support for async tools, a call to the wait tool gets this unknown-tool response. Using the feature requires a hand-written loop.